Adding videos to a Zoom Events Video On-Demand channel is tied to the OAuth scope `zoom_events:write:vod_channel_videos`. Removing a video from the channel is tied to `zoom_events:delete:vod_channel_videos`, and seeing which videos the channel holds is tied to `zoom_events:read:list_vod_channel_videos`. All three have an `:admin` form as well. The endpoints are named Add VOD channel videos, Delete VOD channel video and List VOD channel videos in `granular-scopes.md`, the Zoom plugin's granular scopes reference in Anthropic's knowledge-work-plugins repository.